Which files get examined when Claude validates model names in a Claude Cookbooks pull request? Only the changed files that the prompt lists explicitly. Claude is told not to go looking for additional files and not to review any beyond that list. This boundary is written into the `model-check` command, found at `.claude/commands/model-check.md` in the anthropics/claude-cookbooks GitHub repository.